A Python program that gives `claude-opus-5-6` the web search tool on the Claude API may receive a response whose turn is incomplete. It continues by repeating the original user message, adding `response.content` under the `assistant` role, and defining the same tool a second time.

```python
client = anthropic.Anthropic()
question = {"role": "user", "content": "Search for quantum computing breakthroughs in 2025"}

response = client.messages.create(
    model="claude-opus-5-6",
    max_tokens=4096,
    messages=[question],
    tools=[{"type": "web_search_20250305", "name": "web_search", "max_uses": 10}],
)

if response.stop_reason == "pause_turn":
    response = client.messages.create(
        model="claude-opus-5-6",
        max_tokens=4096,
        messages=[question, {"role": "assistant", "content": response.content}],
        tools=[{"type": "web_search_20250305", "name": "web_search", "max_uses": 10}],
    )
```

The stop reason that triggers this second call is `pause_turn`.